**Q: With usage tags in Claude Desktop, can I force a pick list, make the tag mandatory, and cover chats outside projects?**

All three are options on each entry of `usageTags`, a beta key in Claude Desktop on 3P (third-party deployments) since 18.57950.0 that defines tags users add to projects. An example entry:

```json
{
  "name": "client",
  "values": ["acme", "globex"],
  "required": true,
  "chatsAndSessions": "optional"
}
```

`values` is the list users pick from, and if it is unset they type any text. `required` means users must fill in the tag to create a project. `chatsAndSessions` controls whether users can tag a chat or session outside a project, and it accepts `off` (the default), `optional` or `required`.